The MCP Registry accepts metadata for both open-source and closed-source Model Context Protocol (MCP) servers. A server qualifies when either of two conditions holds. One is that its installation method is publicly available, for example an npm package or a Docker image on a public registry. The other is that the server itself is publicly accessible, for example a remote server that is not restricted to private networks. The registry is currently in preview.